**Q: I upgraded scvi-tools and now things are broken. For a clean reinstall I just uninstall it and install it again, nothing in between?**

One step is missing. When an upgrade causes issues, the bio-research plugin's environment setup reference for scvi-tools (in the anthropics/knowledge-work-plugins repository) recommends a clean install with three commands, and the middle one purges pip's cache:

```bash
pip uninstall scvi-tools
pip cache purge
pip install scvi-tools
```

The order is uninstall first, then `pip cache purge`, then a fresh install. The reference offers this sequence as the fallback for when you have issues; the ordinary route to a newer version is `pip install --upgrade scvi-tools`.